**Q: We have new member approval turned on in our Claude organization, yet three people joined through the invite link without anyone approving them. Is that a bug?**

It's the intended behavior. On Claude Team and Enterprise plans, members who join by invite link are added automatically, whatever your new member approval setting says.

Two exceptions exist. First, on some plans, people with a university email address (such as .edu or .ac.uk) do follow the approval setting, so they may need admin approval before joining. Second, if the organization has reached its seat limit, requests from everyone who uses the link wait for an admin.

To review members before they join, send individual email invitations instead of the link.